`CLAUDE_CODE_OTEL_DIAG_STDERR`, when set to `1`, makes Claude Code write OpenTelemetry exporter diagnostic errors to stderr in a `-p` (non-interactive) session or an Agent SDK session. A Prometheus port collision is one example of such an error. With the variable unset, these diagnostics appear only when `--debug` is used. It requires Claude Code v2.1.179 or later.

```bash
export CLAUDE_CODE_OTEL_DIAG_STDERR=1
```